An individual Claude Console account can't read or replace an IP allowlist through the beta Admin API, and neither can an organization managed by a cloud platform, where the endpoints are unavailable and the answer is 403 or 404. Setup mistakes fail similarly: forgetting the beta header, using an access token without `org:admin`, or presenting a credential meant for another organization type. Try again with the header and a fitting credential, then turn to Anthropic support. These mistakes, individual accounts and organizations that can't use the endpoints all produce status 404.